# Worked Example: A Spec and the Productboard Connector's Document Tools

Teams write specs in Productboard, the product management platform where they also capture customer feedback and plan features and initiatives. The Productboard connector in the Claude marketplace gives Claude direct access to work with that data. This illustration follows one imagined spec and matches each stage with the connector's tools whose names fit it; the listing names the tools without describing their behavior.

1. **Drafting.** A product manager starts a spec. The matching tool is `documents_create_document`, and the group also offers `documents_get_document_guide`.
2. **Filing.** The spec needs a home and a better title. Three tools organize items: `documents_create_folder`, `documents_move_item` and `documents_rename_item`.
3. **Review.** Teammates discuss the draft. The comment and mention tools are `documents_create_comment`, `documents_get_comments`, `documents_reply_to_comment` and `documents_resolve_mention`.
4. **Revision.** The text changes after review. Two tools are named for changing content: `documents_edit_document` and `documents_replace_document_content`.
5. **Retrieval.** Someone later needs the agreed version. `documents_search_product_documents` is the search tool and `documents_get_document` is the read tool.
6. **Building.** An engineer picks up the work in Claude Code. According to the connector's listing, engineers in Claude Code build from the current spec, so what gets built matches what the team agreed.

Stages 1 through 5 together name every tool in the connector that begins with `documents_`.